Separating signal from noise in a busy Slack alert feed follows a fixed ladder. Alert storms, twins and repeats end up in a single thread. A flapping or stale alert gets one flag, and acking or clearing it is something Claude never does. Chatter gets silence. Bad alert rules receive drafted fixes, and a team can opt for a scheduled review covering alerts that went unanswered. The skill that does this continuous sorting is `incident-investigate`, in Anthropic's claude-tag-oncall plugin.